Overwriting a conversation history should wait until the Claude API has actually produced a summary. In Python, that guard is a test of the response's stop reason, and the new history is the summary as an `assistant` message followed by the preserved messages:

```python
if summary.stop_reason == "compaction":
    history = [{"role": "assistant", "content": summary.content}, *recent]
```

The variables `recent` and `summary` come from two earlier steps, where `KEEP_TURNS` counts the turns to preserve and `SYSTEM` holds the system prompt:

```python
split = -2 * KEEP_TURNS
older, recent = history[:split], history[split:]
summary = client.beta.messages.create(
    model="claude-opus-5-6", max_tokens=16000, system=SYSTEM,
    betas=["compact-2026-09-04"], messages=older,
    compaction={"type": "summarize"},
)
```

This sequence is keep-tail compaction, a beta feature.